A token for the Zoom MCP server needs permission for five kinds of access. Searching across Zoom Meeting, Zoom Chat and Zoom Doc takes `ai_companion:read:search`. Finding and viewing meetings takes `meeting:read:search`, and seeing a meeting's assets takes `meeting:read:assets`. Listing every cloud recording of a user calls for `cloud_recording:read:list_user_recordings`, while reading what a recording contains calls for `cloud_recording:read:content`. The Zoom plugin's zoom-mcp runbook, in Anthropic's knowledge-work-plugins repository, gives this set as its minimum Zoom MCP OAuth scopes.